**We've settled on a model for our agent and the Claude API bill is still bigger than I'd like. What else can we do?**

Three levers remain once the model is chosen. First, implement prompt caching if your requests send the same context repeatedly, since caching reduces what that repeated context costs. Second, send tasks that aren't time-sensitive through the Batch API. Third, monitor usage by tracking token consumption to spot optimization opportunities; usage tracking is available in the Claude Console.

Batch API and prompt caching discounts can be combined. The exception is Claude Managed Agents, whose sessions have no batch mode, although prompt caching multipliers still apply to them.